"I set the output limit low, so why did this job run so long?" asks an engineer whose podcast research agent, built on the Claude API with `claude-opus-5-6` and thinking on, gathers background on a guest through a dozen tool calls.

The limit she set was `max_tokens`, and it is applied to each request separately. A tool loop is a single assistant turn spread over many requests: Claude calls a tool, the application sends the result, and a new request continues the same response. Each of those requests gets its own `max_tokens` allowance, so the setting places no bound on the turn as a whole.

For the entire research job, Claude Platform offers a task budget, which gives Claude a target for the turn. She should also expect thinking from the turn's earlier requests to remain in the context and be billed as input.